An online seller wants Claude to list products on a marketplace: attach photos, and run a small script on the listing form. Out of the box, the agent can do neither.

The beta browser toolset in Anthropic's Python and TypeScript SDKs ships with `javascript_exec` and `file_upload` off. Construct a driver subclass that implements both, enable them in `configs`, and pass a `confirm` callable, which approves or refuses calls. `file_upload` also needs a `file_policy`:

```python
from anthropic.tools.browser import BetaLocalFilePolicy

browser = MyBrowser(
    backend,
    configs={"javascript_exec": {"enabled": True}, "file_upload": {"enabled": True}},
    confirm=make_confirm(),
    url_policy=url_policy,
    file_policy=BetaLocalFilePolicy(
        upload_roots=["/task/uploads"],
        download_dir="/task/downloads",
        expose_download_paths=False,
    ),
)
```

`make_confirm()` is your factory returning the callable, and `url_policy` checks `navigate` URLs. TypeScript uses `configs`, `confirm`, `urlPolicy` and `filePolicy`. `BetaLocalFilePolicy` protects only a browser sharing the SDK process's filesystem. Enable `javascript_exec` only when egress rules limit outbound connections to the hosts the task needs.